**Why stateless MCP made a clean break from sessions set up by handshake**

Two code paths for one core function mean more to write, more to test, more to maintain and more places for bugs, in every client and every server. They also conflict with the design principle that a core function should have a single obvious way to be done. Those costs explain why the Model Context Protocol proposal SEP-2575 (created 2025-06-18) removed the initialization handshake outright. The option it considered and turned down was an optional handshake, which would have let clients pick between a persistent session and self-contained requests. Requirements in force today are in the current specification.